`anthropic-version` is a header that curl callers of Anthropic's Admin API must send on every request, in addition to a credential. Its value is an API version such as `2026-10-21`. This request fetches organization info, with an Admin API key in the `x-api-key` header:

```bash
curl https://api.anthropic.com/v1/organizations/me \
  -H "x-api-key: $ANTHROPIC_API_KEY" \
  -H "anthropic-version: 2026-10-21"
```